**Briefing: what the Informatica Catalog Discovery listing claims, and what Anthropic cannot verify**

The Claude marketplace page for Informatica Catalog Discovery holds two kinds of statement: a description of the plugin and a caution about plugins in general. They are best read together.

**The description.** The plugin is an MCP server that works with Cloud Data Governance and Catalog (CDGC), where AI agents use it to find and explore enterprise data assets. Its listing offers agents two ways to search the CDGC catalog, which are natural language queries and structured keyword queries. Beyond search, the listing says that agents can retrieve comprehensive asset metadata and understand the relationships between data assets. The tool list has two entries:

- `search_assets`
- `get_asset_details`

**The caution.** The same page tells users to rely only on plugins whose developers they trust. It says of Anthropic that the company "does not control which tools developers make available and cannot verify that they will work as intended or that they won’t change."

**Reading the two together.** The search, metadata and relationship capabilities are claims made in the listing for Informatica Catalog Discovery. Anthropic does not decide which tools the developer offers, cannot confirm that `search_assets` and `get_asset_details` will behave as intended, and cannot promise that they will stay as they are.